Prompts, responses, and model reasoning from an Enterprise Frontier Safeguards (EFS, beta) workspace on Claude Platform on AWS are written out in an encrypted format of Anthropic's, and this material is called Sealed Safety Data. It stays unreadable to your staff in your own bucket too. It might be sent to Anthropic-managed storage for as long as your bucket choice hasn't taken effect, and that holds for brand-new workspaces and for organizations with a Legacy Zero Data Retention (ZDR) arrangement. You direct it to your bucket with the workspace setting **Sealed Safety Data storage**.